**Porting refusal checks from whole responses to streaming**

An integration that switches its Claude API calls to streaming still needs to notice declined requests, and the test remains whether `stop_reason` is `"refusal"`. What moves is the place where the value is found. In a stream, both `stop_reason` and the accompanying `stop_details` object arrive inside the `delta` of one event type, so the stream handler needs a case for `message_delta` that reads them there.